A consistency proof in the Access Transparency transparency log (beta) shows that the latest checkpoint extends an earlier one. Checkpoints are signed statements that commit to all entries so far, and the proof comes from the Compliance API's `GET /v1/compliance/transparency_log/consistency`. If the log can no longer prove that it extends a checkpoint it once signed for you, treat the outcome as a verification failure. Do not classify it as a usage error.